Clearing out a stale note from a Claude Managed Agents memory store (public beta) leaves a trace: like any other mutation, the removal is recorded as a memory version, an immutable snapshot, here with the `operation` value `"deleted"`. When the removal should depend on the memory's content hash, pass that hash as `expected_content_sha256`. Both the plain and the conditional form use `memories.delete`; this Python SDK example is the conditional one:

```python
client.beta.memory_stores.memories.delete(
    mem.id,
    memory_store_id=store.id,
    expected_content_sha256=mem.content_sha256,
)
```